**Who makes the decision? Sorting Claude Platform features by control**

Several features differ mainly in which party decides: the developer's application, Claude, the API or the SDK.

| Decision | Feature | Decided by |
| :-- | :-- | :-- |
| How much to think | Extended thinking | You, with a fixed `budget_tokens` value on each request |
| Whether and how much to think | Adaptive thinking | Claude, request by request |
| When to summarize | Threshold compaction | The API, once a token threshold is reached |
| When to summarize | On-demand compaction (Messages API) | Your application |
| Whether a tool is called | Forced tool use (Messages API) | You: any tool, or one specific tool, in place of a direct answer |
| Which tool definitions load | Tool search tool | Claude, by searching your catalog |
| When a slow result is delivered | Async tools (Messages API) | You: answer the call right away, send the result when ready, and Claude works meanwhile |

Turning thinking off gives an answer with no up-front thinking, but the choice exists only on models that allow it.

The two compaction rows also differ in mechanics. Threshold compaction summarizes older context inside the request itself, whereas on-demand compaction replaces earlier messages with a summary written by Claude. Context editing, also in the Messages API, produces no summary: it clears chosen content, for instance old tool results or thinking blocks.

Timing can be handed to the SDK as well. The tool runner is a helper that executes your tools when Claude calls them and returns their results. It has a compaction method that waits until the current turn and its tool calls are done, then sends the on-demand compaction request on your behalf.